**Four kinds of frontend testing**

For a team deciding how to test its frontend, Anthropic's Engineering plugin names accessibility and visual regression testing alongside interaction tests and component tests. Visual regression here refers to catching unintended changes in how the interface looks. The four-part recommendation is the "Frontend" entry of the testing-strategy skill, which Anthropic publishes in the GitHub repository anthropics/knowledge-work-plugins and which gives separate recommendations for API endpoints, data pipelines and infrastructure.